A CIO who wants the current list of Anthropic's subprocessors, or more documentation on the company's certifications, has one address to check for both. The Claude for legal adoption roadmap reports two credentials for Anthropic: a SOC 2 Type II audit and ISO/IEC 42001:2023 certification, which covers responsible AI management. The subprocessor list is kept updated as it changes, and it is published, along with the further documentation, at trust.anthropic.com.